# Sign in with Claude compared with auto-connect

Anthropic describes two complementary ways of getting people connected to a plugin, which is the link between Claude and an outside app or tool. One is Sign in with Claude, launched in beta on December 16, 2026. The other is auto-connect.

| | Sign in with Claude | Auto-connect |
|---|---|---|
| Who acts | The user, with their own Claude account | An admin |
| What happens | The user signs up for or signs in to a supported plugin | The admin connects plugins for everyone in the organization |
| Plans named by Anthropic | Free, Pro, Max, Ultra and Team (beta) | Team and Enterprise admins |

Team is the only plan that appears in both lists.

Sign in with Claude works at the level of the individual. Whether a person is registering for a new app or connecting a plugin, using the Claude account leaves one less login to manage. It also serves people who are already customers: someone who has an account with a plugin can link to that account with their Claude account. Anthropic presents this linking as a way for developers to get more of their existing users connected.

Auto-connect works at the level of the organization, because one admin's action covers all of its members.

The two are not exclusive, and signing in with Claude works alongside auto-connect. Anthropic says a plugin that supports both gains more reach, since connecting becomes easier for individuals and for organizations alike.